**I figured that once a user approves a skill by name, my host can remember that for good. Is that how it works with skills over MCP?**

That isn't how approval works in the MCP Skills extension (`io.modelcontextprotocol/skills`). Persisted approval MUST bind to the complete set of the skill's file URIs and digests, where a digest is the SHA-256 hash of a file. The skill's name alone is not what the user approved.

If a file is changed, added or removed, the approval is revoked, and the host MUST obtain approval again before loading or executing. Suppose a user approved `skill://code-review/SKILL.md` and the server later edits `skill://code-review/references/checklist.md`. The digest of that supporting file changes, so the earlier approval no longer holds even though `SKILL.md` is untouched.